**The `Icon` interface in SEP-973**

`Icon` is the TypeScript interface that SEP-973, a Model Context Protocol (MCP) proposal created 2025-07-15, defines for one icon:

```typescript
export interface Icon {
  src: string;
  mimeType?: string;
  sizes?: string;
}
```

Only `src` is required, and it holds a standard URI pointing to an icon resource. An icon can be given as an icon URL or as a base64-encoded data URI. This is the shape as accepted, and the current MCP specification is authoritative for later changes.